**Q: IT is turning on allowManagedHooksOnly. Our production gate lives in the repo's .claude/settings.json, which is checked into git, so it should keep running as before?**

It won't. With Claude Code's `allowManagedHooksOnly` setting on, only three kinds of hooks run: managed hooks, Agent SDK hooks, and hooks from plugins that managed settings force-enable. Hooks in user, project and local settings are blocked, and that includes a project's .claude/settings.json. A hook is a script that runs before Claude acts and can allow, ask or block, so a blocked hook means the gate is no longer enforced. Anthropic's AI-native SDLC playbook therefore says to define the approval gate in the managed file's own `hooks` block.